The finance lead at a bakery-franchise software firm asks a developer to show that the Access Transparency record of today still contains everything it held in March. The developer goes looking for a way to download March's signed state.

The Compliance API offers no such download: it never serves historical checkpoints, the signed statements that commit to the log's entries so far. The transparency log (beta) works from checkpoints that you kept when they were served to you. Given one, send its tree size:

```
GET /v1/compliance/transparency_log/consistency?from={size}
```

The result is a consistency proof, which shows that the log extends the earlier checkpoint. It always runs to the latest published checkpoint. If the firm stored a March checkpoint, that request answers the question. If it did not, the developer should begin saving each checkpoint from now on.